Tomás, a mobile developer, has three chores to hand to Claude. A weekly repository summary has to arrive even while he travels with his laptop shut. A daily cleanup touches build folders on his own disk. And this afternoon he wants repeated checks on a deploy while he keeps working.

Claude Code offers three ways to schedule recurring or one-off work, and each chore maps to one of them.

- **Cloud tasks** are for work that should run reliably without the user's machine, so the weekly summary belongs there.
- **Desktop tasks**, set up in Claude Code Desktop, are for work that needs local files and tools. The cleanup fits, provided the app is open and the computer is awake when it is due.
- **`/loop`** is for quick polling during a session, which covers the deploy check for as long as his session stays open.